"Why do these signed statements name different logs when I used the same key?" asks an engineer at a publishing house. Its three imprints use Claude for manuscript summaries, each as a child organization, and he expected one company-wide history of access events.

No combined history is involved. With the Access Transparency transparency log (beta, for eligible customers, read through the Compliance API), every child organization has its own log, its own origin and its own saved checkpoint. The origin is the fixed string identifying a log, `axt.anthropic.com/<organization UUID>`, and it never changes for the life of the organization. A checkpoint is the signed statement that commits to every entry so far through a Merkle tree hash.

His parent-organization key, with `organization_id`, only selects which enrolled imprint's log to read. He should expect three origins and keep three saved checkpoints, each stored against the imprint it came from.